**The scripted run finished, but the lint step never happened**

Nadia, a build engineer, launches Claude Code with `-p` from a script in a freshly cloned repository. The project's review helper produces its output, yet the lint script listed in its file doesn't run. She had already approved the parent directory holding all her clones.

The lint script is a frontmatter hook, a hook defined in a project-level subagent's markdown file. Until the folder containing that agent file is trusted, the subagent still runs, but Claude Code skips its frontmatter hooks and logs an error to the debug log explaining how to trust the folder.

This rule is stricter than the one for hooks in settings files. Trusting a parent folder isn't enough, and a `-p` session doesn't count as trusted. Nadia reads the error in the debug log and accepts the workspace trust dialog for the folder that contains the agent file.